`--api-url` is a flag of `setup init`, the command that attaches to or creates an MCP tunnel on Claude Platform (research preview) and generates its certificates. The flag sets the Claude API base URL. It has no default and the value is required. As an alternative to the command line, `setup init` also reads this URL from the `API_URL` environment variable.